Client code that runs tools and answers Claude with `tool_result` blocks (the content blocks that report a tool's outcome) can leave out one beta tool, because that tool is handled on the server. Nothing executes on the developer's machine for it, and no result message is owed. That tool is the advisor tool on the Claude API. A developer planning an integration budgets no execution code and no reply step for it.